**Self-test: cache lifetimes, Managed Agents and retention**

Prompt caching on Claude Platform lets repeated prompt prefixes be reused instead of processed again. Answer each item before reading on.

**1. How long does a Managed Agents cache entry live by default, and where can its activity be seen?**
The default lifetime is 5 minutes. Cache reads and writes show up in the session's usage.

**2. A team on Microsoft Foundry wants prompt caching through Managed Agents. Is it listed there?**
No. Managed Agents caching is in beta, covers all models, and is listed for the Claude API, Claude Platform on AWS and Claude Models on Google Cloud (Anthropic managed). Microsoft Foundry lists only the Messages API for prompt caching, as do Amazon Bedrock, Amazon Bedrock (bedrock-runtime) and Claude Models on Google Cloud (Google managed).

**3. Name the two data handling programs for which prompt caching is eligible, with the endpoint and the caveat.**
They are zero data retention (ZDR) and HIPAA readiness. The applicable endpoint is `/v1/messages`. The ZDR eligibility carries restrictions that apply to Covered Models.

**4. If prompts are not stored under ZDR-eligible handling, what makes a cache hit possible?**
KV (key-value) cache representations and cryptographic hashes are held in memory for the cache TTL, meaning the entry's lifetime. They are promptly deleted after expiry. Prompts and Claude's outputs are not stored, subject to the Covered Models restrictions from item 3.